An IT administrator at a mid-sized firm has been asked to let the attorneys run cited U.S. legal research from Claude. Before rolling anything out, he needs to know which company is behind the service and what each attorney's account must have.

The Westlaw Deep Research skill, `cocounsel-legal:deep-research`, belongs to the CoCounsel Legal plugin in the anthropics/claude-for-legal repository, and its provider is Thomson Reuters. It requires a CoCounsel Legal subscription with the MCP connector enabled for the user's account, so there are two things to confirm: the subscription and the connector. The skill works through the `cocounsel-legal` MCP server, and it tells Claude to verify that this server is available before starting research. If it is not connected, Claude is to inform the user and stop. Entitlement or access questions go to cocounselsupport@tr.com.